# Design note: platform identity for Google and Azure upstreams

A Claude apps gateway needs credentials for each upstream, meaning each inference destination listed in `gateway.yaml`. For Google Cloud's Agent Platform (`provider: vertex`) and Microsoft Foundry (`provider: foundry`), the preferred settings let the hosting environment supply the identity.

```yaml
upstreams:
  - provider: vertex
    region: us-east5
    project_id: example-prod
    auth: {}
  - provider: foundry
    resource: example-foundry
    auth: { use_azure_ad: true }
```

**On Kubernetes**, both clouds tie a cloud identity to the gateway's service account. GKE's Workload Identity binds a GCP service account to the Kubernetes service account, which carries the annotation `iam.gke.io/gcp-service-account: claude-gateway@<proj>.iam.gserviceaccount.com`. AKS federates a User-Assigned Managed Identity with the cluster's OIDC issuer and binds it to the service account, and the gateway finds it via `WorkloadIdentityCredential`.

**On other hosted platforms**, the identity is attached to the service. Cloud Run and GCE use the service's service account, which must have `roles/aiplatform.user`. ACI and App Service use a system-assigned or user-assigned managed identity enabled on the resource.

**Elsewhere**, a `vertex` upstream can keep `auth: {}` through Workload Identity Federation. After setting up federation, generate a credential configuration file with `gcloud iam workload-identity-pools create-cred-config`, place it on the gateway, and point `GOOGLE_APPLICATION_CREDENTIALS` at it. A token file chosen as the credential source has to be refreshed ahead of its token's expiry.

For Microsoft Foundry, `DefaultAzureCredential` also accepts the Azure CLI or environment credentials. An `auth.api_key` remains available, at the cost of project-wide scope and no automatic rotation.